**What happens in PHP when a Managed Agents webhook fails its signature check? Do I get `false` back?**

You get an exception. The Claude PHP SDK's beta method `$client->beta->webhooks->unwrap()` takes the raw request body and the request headers, then checks the signature against `ANTHROPIC_WEBHOOK_SIGNING_KEY`. It either returns the typed event or throws `Anthropic\Core\Exceptions\WebhookException`, so handle failure in a `catch` block:

```php
use Anthropic\Core\Exceptions\WebhookException;

try {
    $event = $client->beta->webhooks->unwrap(
        file_get_contents('php://input'),
        getallheaders(),
    );
} catch (WebhookException $e) {
    // Verification failed: do not process the request
    return;
}
```

`file_get_contents('php://input')` supplies the body as it arrived, and `getallheaders()` supplies the headers. After a successful call, `$event` holds the verified Claude Managed Agents event.